**We have services in several languages. How do I get at the specific linked billing error code through the Anthropic SDK?**

Catch the error class for the HTTP status, then read the code from the error object. For linked billing (beta, billing Claude API requests to a customer's linked organization), the name is `error_code`, with these language-specific forms:

| SDK | Accessor |
| --- | --- |
| TypeScript | `errorCode` |
| C# | `ErrorCode` |
| Go | `ErrorCode()` |
| Java | `errorCode()` |
| PHP | `getErrorCode()` |

In every SDK but Go, a class covers all errors with its status, so the class alone doesn't tell you which linked billing error occurred. Go has a single type, `*anthropic.Error`, for every status, so check its `StatusCode` to learn which status you got.